When the final attempt to delete a project in the new projects experience ends in a timeout or an error, the project's state still has to be checked. These claude.ai projects hold remote sessions instead of chats. The check is a read, so it needs a Compliance Access Key that has the read scope (`read:compliance_user_data`) and covers the organization that the project belongs to. With that key, a Claude Enterprise caller follows up the non-200 Delete project result by calling Get project details in the Compliance API.